"Deploying Claude across your organization," Anthropic's guide to deploying Claude Cowork, draws its examples from two groups. One is Anthropic's own finance, legal, sales and product teams. The other is customers running Claude Cowork in production, including Thomson Reuters, Zapier and Jamf. The guide says that the use cases are specific to Anthropic and other enterprises, but the best practices and patterns are not.